Claude in Chrome, the browser extension available on paid Claude plans, has two suggested remedies for performance issues. The first is closing tabs that aren't needed, which frees up browser resources. The second is reshaping the work itself: a complex task can be divided into smaller steps instead of being handed to Claude all at once.